**Our privacy policy is linked in the site footer. Surely that covers people who register using their Claude account?**

Having the policy is only part of the requirement. With Sign in with Claude (in beta), you present two documents to the user before you create an account for them: your privacy policy and your own terms. In the flow, that moment comes after you validate the ID token, see a `sub` (the user's identifier for your app) that is new, and find no existing account with the same email address. Show both documents, then create the account.

Check the policy's content too. Section 2 of Anthropic's Linked Identity Terms requires you to maintain a privacy policy that covers Sign-In Data, such as name and email address.